Managed Agents on Claude Platform declares Model Context Protocol (MCP) servers on the agent itself. This differs from the Messages API, where the beta MCP connector expects `mcp_servers` and a matching `mcp_toolset` in `tools` with every request. Credentials in Managed Agents are supplied at the session level: each session references a vault, so the agent definition contains no secrets.